# How to block a dangerous Bash command with a Python Agent SDK hook

A hook in the Python Agent SDK (`claude-agent-sdk`) is a callback that runs on a named event during a Claude Code session. A hook on the `PreToolUse` event can refuse a tool call. These steps stop any Bash command that contains `rm -rf /`.

**1. Write the callback.** Make it an async function that takes `input_data`, `tool_use_id` and `context`, and returns a dict. The tool's name is in `input_data["tool_name"]` and its arguments are in `input_data["tool_input"]`.

**2. Deny or stay silent.** To block the call, return a `hookSpecificOutput` whose `permissionDecision` is `"deny"`. When the hook has nothing to decide, return `{}`.

**3. Register it.** The `hooks` option of `ClaudeAgentOptions` maps each event name to a list of `HookMatcher` objects. Pass the options to `query()`.

```python
import asyncio
from typing import Any
from claude_agent_sdk import query, ClaudeAgentOptions, HookMatcher, HookContext


async def validate_bash_command(
    input_data: dict[str, Any], tool_use_id: str | None, context: HookContext
) -> dict[str, Any]:
    if input_data["tool_name"] == "Bash":
        command = input_data["tool_input"].get("command", "")
        if "rm -rf /" in command:
            return {
                "hookSpecificOutput": {
                    "hookEventName": "PreToolUse",
                    "permissionDecision": "deny",
                    "permissionDecisionReason": "Dangerous command blocked",
                }
            }
    return {}


options = ClaudeAgentOptions(
    hooks={
        "PreToolUse": [
            HookMatcher(matcher="Bash", hooks=[validate_bash_command], timeout=120)
        ]
    }
)


async def main():
    async for message in query(prompt="Analyze this codebase", options=options):
        print(message)


asyncio.run(main())
```

Because of `matcher="Bash"`, the validator runs on Bash tool calls. Dropping the matcher would make it match every tool. The value `timeout=120` allows two minutes for validation, and a `HookMatcher` written without `timeout` uses the default timeout for its event.